**Inputs read by forecast_scope.md**

The `forecast_scope.md` prompt in Anthropic's Clinical Trial Forecast skill has Claude read up to three files:

```
question.md
raw/ctgov/{{focal_nct}}.json
intake/notes/background.md
```

`question.md` is the person's request, verbatim. The JSON file is the registry record of the focal trial, meaning the one being forecast. `intake/notes/background.md` is read only if it exists, and holds background that the person supplied. Claude is told to treat that background as confidential unless it is plainly public, as a press release or a publication is.